What a function does determines its error type in Anthropic's Rust SDK, since each one returns the narrowest error it can fail with and omits variants that it cannot produce. A function that only parses fails with `ParseJsonError`. One that reads a response fails with `StreamError` or `BodyError`, and one that sends a request fails with `CallError`. A program that wants a single type for all four can convert each of them into `anthropic::Error`.